**`self_hosted` environments in Claude Managed Agents**

A `self_hosted` environment has an agent's tools execute on the developer's own worker instead of in a container that Anthropic provisions. Three signals point to it in Claude Managed Agents: tools must run on the developer's infrastructure, secrets cannot leave that infrastructure, or the job depends on binaries or data that the cloud container won't have. When none of these applies, use a `cloud` environment.